**Right now I iterate over the entire file list just to find the size of one file in Claude's Files API. Feels wasteful. Is there a direct lookup in the TypeScript SDK?**

There is: `client.files.retrieveMetadata()`. Hand it the file ID as a string, and it returns the metadata for that single file, meaning descriptive fields such as the name and size:

```typescript
import Anthropic from "@anthropic-ai/sdk";

const client = new Anthropic();

const meta = await client.files.retrieveMetadata("file_011CNha8iCJcU1wXNR6q4V8w");
console.log(meta.filename, meta.size_bytes);
```

Here `meta.filename` is the file's name and `meta.size_bytes` is its size in bytes. Use `@anthropic-ai/sdk` 0.119.0 or later, with no beta header. The Files API can't be used on Amazon Bedrock or Google Vertex AI.